A head of research keeps a list of ambitious ideas that were shelved because each looked too slow to build. League, which makes software for health plans and providers and went company-wide on Claude Enterprise, now has a routine for ideas like these. CEO and Co-founder Dan Galperin said in Anthropic's customer Q&A with League that the company's whole R&D process runs on what it calls "bets." In a bet, a small team takes two or three weeks to build out an ambitious idea that League would previously have ruled out as taking too long. The team comes back with a working prototype that League can put in front of the market. Galperin described the cycle as "insanely fast."